A technical writer at a software agency is assembling a timeline for an internal wiki. She wants the day on which each of several Claude models was placed under Anthropic's additional safeguards, and her notes mix up the versions.

The dates she needs are the Covered Model designation dates. A Covered Model is a Claude model that Anthropic designates when its capabilities warrant additional safeguards or other treatment. The six listed models were designated in pairs:

| Designation date | Models |
| --- | --- |
| June 9, 2026 | Claude Mythos 5, Claude Fable 5 |
| August 31, 2026 | Claude Mythos 5.1, Claude Fable 5.1 |
| November 9, 2026 | Claude Mythos 5.2, Claude Fable 5.2 |

When a model is designated, Anthropic adds it to the list, and the Covered Model policies take effect for that model on every surface where it is offered.